Trusting a workspace is the step that lets most environment variables from a repository's settings reach a Claude Code session. Until then, values in `.claude/settings.json` (project) and `.claude/settings.local.json` (local) wait, other than variables classified as safe. A non-interactive run started with `-p` never shows the trust dialog, so it loads the values as it starts. Saving an edit that changes the merged result causes a running local session to apply them again. All of this timing concerns the `env` key of those two files.